**Worked example: from five findings to a ranked list**

This hypothetical case applies the triage method in Anthropic's guide "Using LLMs to secure source code" (May 27, 2026). Suppose a scan returns five verified findings.

- A and B are SQL injection reports in one file, six lines apart.
- C and D report the same missing global auth check on two endpoints.
- E is a different vulnerability class in the same file as A.

**Deduplicate by root cause.** Scanners often flag one bug at several call sites or report several symptoms of one cause. One practical approach starts with a cheap deterministic pass: same file, same category, line numbers within ten lines of each other. That merges A and B. A model then applies qualitative rules to the rest.

Duplicates are the same root cause worded differently, one vulnerability at multiple call sites, a missing global protection reported per endpoint, or a cause and its consequence flagged in the same path. C and D therefore merge. Distinct findings are different vulnerability classes in one file, different variables reaching different sinks, two independent bugs in one helper, or the same missing check on two endpoints that each need their own fix. E stays separate, leaving three findings.

**Rate severity.** For each, the model writes answers on six criteria before scoring: reachability, attacker control of the input, preconditions, authentication, read versus write, and blast radius. Writing the evidence first keeps it from anchoring on the class ("SQL injection, so critical").

The guide's starting thresholds, to be adjusted per system, are critical or high for zero preconditions with unauthenticated remote access, medium for one or two preconditions or an authenticated path, and low for three or more preconditions or local-only. If A requires a logged-in user, it rates medium.